`max_uses` is an optional integer on the advisor tool definition in the Claude Messages API (beta header `advisor-tool-2026-03-01`). It limits how many times the executor, the model doing the task, can call the advisor model in a single turn, and it is unlimited by default. After the cap is reached, additional calls return an `advisor_tool_result_error` with `error_code: "max_uses_exceeded"`, and the executor carries on without more advice.

```json
{"type": "advisor_20260301", "name": "advisor", "model": "claude-opus-5-6", "max_uses": 3}
```